A user who asks Claude "how are our evals doing" or says "run the eval suite" is using phrases that the DataHub Skills plugin lists as triggers. So is a user who types "run our evals", or who names one eval with "run eval urn:li:eval:...". Requests like these call for running the evals saved in DataHub and reporting their answers for judging, which is the job of the plugin's `datahub-evals` skill.